**Q: How should I think about throttling when I fetch lots of cloud session transcripts from the Claude Compliance API? One limit or several?**

Plan for two. Each call to `GET /v1/compliance/apps/sessions/remote` (the list of cloud sessions, called remote sessions) or `GET /v1/compliance/apps/sessions/remote/{session_id}/messages` (one transcript) counts against the shared Compliance API rate limit. The same call also counts against a second request budget that is specific to these two endpoints. A client that tracks only the shared limit is therefore missing one of the constraints, and it should be prepared for 429 Too Many Requests responses. Both the listing calls and the transcript calls draw on both limits. These endpoints are available only to Claude Enterprise organizations, and coverage of some products is in beta.